Does an invite-handling script need a different key-swap routine when it targets Claude Enterprise instead of the Claude Console? It doesn't. In both cases you begin by making another key, then run the script on that key and confirm its requests go through, and end by removing the previous key. Those three actions make up the procedure for replacing an Admin API key, whether it is the Console kind or the Enterprise kind.